**Q: Which IAM role lets my account call Claude through our Google Cloud project, and can I grant it to myself?**

The identity that calls Claude Models on Google Cloud (Anthropic managed) needs `roles/claude.user` on the project. Grant it with this command, replacing `my-project-id` with your project ID and `you@example.com` with your Google account:

```bash
gcloud projects add-iam-policy-binding \
  my-project-id \
  --member="user:you@example.com" \
  --role="roles/claude.user"
```

You can run it yourself only if you have permission to change the project's IAM policy. If you lack that permission, ask your admin to run the command for your account. The gcloud CLI also has to be signed in first, with `gcloud auth login` or `gcloud init`.